A marketing director presents results to colleagues with different habits: one reads explanations, one wants a chart, and one likes to click through the numbers. Preparing three versions would normally fall to an analyst. According to Anthropic's case study, Claude enables Triple Whale's agents, whose default model was Claude 3.7 Sonnet, to deliver insights in three formats at the same time. The first is text analysis, the second is data visualization, and the third is interactive data presentations built with React components. The case study gives the reason for this multi-format approach: it helps users understand complex data and act on insights that would otherwise require specialized analysts. Each of her colleagues' preferences matches one of the three outputs.